To see when Anthropic touched its AWS roles last month, a wedding venue group's engineer is sketching a custom logging pipeline. The roles belong to the Amazon S3 bucket behind a booking-notes assistant on Claude.

AWS already keeps this record. With customer-owned storage in Enterprise Frontier Safeguards (in beta), AWS CloudTrail logs a call in the customer's account each time Anthropic assumes one of the bucket's IAM roles. The records appear in CloudTrail **Event history**, which retains them for 90 days with no setup, so last month is covered.

He needs to select `us-east-2`, since **Event history** displays one AWS region at a time. Every record carries a source identity naming the kind of work, and each later call in that session carries the same one.